Following a colleague's notes, a financial analyst who looks after her team's Macs tries to examine the Claude panel in Word through Safari. The notes say to open a menu for developers, but she cannot find that menu in Safari.

The menu is called Develop, and it has to be enabled. She opens Safari → Settings → Advanced and checks *Show features for web developers*.

The debug command of Anthropic's claude-for-msft-365-install plugin lists this as gate 2 of the three settings needed to use Safari Web Inspector on the Claude Office add-in under macOS. It does not suffice alone. Gate 1 is the `OfficeWebAddinDeveloperExtras` setting, written with `defaults write` after quitting the Office app. Gate 3, on Sonoma and later, is turning Terminal on under System Settings → Privacy & Security → Developer Tools.